# Troubleshooting: fast mode in Claude Desktop on 3P Code sessions

Fast mode gives significantly quicker answers from some Claude models with no change in quality, and each token costs more. In Claude Desktop on third-party (3P), it is available in Code sessions for entries of the `inferenceModels` list that have `supportsFastMode` set to `true`.

## Users can't turn fast mode on

Work through these causes:

1. **The app is too old.** The feature needs Claude Desktop 20.10192.0 or later.
2. **The entry isn't marked.** Set `supportsFastMode` to `true` on it.
3. **The same Claude model is listed more than once.** One unmarked entry blocks fast mode for every entry of that model, so mark each of them.
4. **The model ID has a date suffix.** An ID that ends in a hyphen and a date (`-YYYYMMDD`) can't use fast mode.
5. **The session started through a corporate launcher.** Fast mode stays off in those sessions.
6. **A Claude apps gateway configures the device.** That gateway supplies the model list and has no way to mark models in it, so fast mode stays off.

## The session runs at standard speed

Either the Claude Console organization doesn't allow fast mode, or Google Cloud refused the fast request. In both cases the session continues at standard speed.

## Messages fail while fast mode is on

The Claude API or the LLM gateway may be refusing fast mode for that model. Messages can keep failing until the user turns fast mode off. Check that the provider offers fast mode for the marked model. The setting works on the Claude API, on Google Cloud's Agent Platform, and through an LLM gateway.